**Q: I shuffle all my chunks before sending them to Claude for context generation. Order shouldn't matter, should it?**

Order matters a lot when you use prompt caching. For contextual embeddings, Claude receives the full document along with one chunk and writes a short context for that chunk. In the approach from the Claude Cookbook contextual retrieval guide (September 13, 2024), the full document is written to the cache once and then read repeatedly, for each chunk in that document. Processing documents sequentially, instead of randomly shuffling chunks, is crucial for maximizing cache efficiency. The same mechanism explains why documents with more chunks benefit more: a single cache write is followed by more cache reads. Drop the shuffle and work through your chunks document by document.